**Q: If `/auto-mode-setup` adds its own block or allow rules, do I lose Claude Code's built-in auto mode rules?**

Generally no. The auto mode classifier has three rule lists, `allow`, `soft_deny`, and `hard_deny`, and the literal string `"$defaults"` in a list keeps that list's built-in rules. When you accept an `/auto-mode-setup` draft, Claude Code includes `"$defaults"` in each of those lists that the draft adds entries to, so the built-in rules you haven't replaced stay in effect.

There is one exception: if you already wrote an `allow` list without `"$defaults"`, Claude Code doesn't add it there. In that case, add the string yourself in `~/.claude/settings.json` if you want the built-in `allow` rules, then run `claude auto-mode config` to see the result.